When every chat in a classic Claude project should follow the same guidance, for example a preference for short answers, the guidance can be written once for the whole project. The user clicks "Set project instructions," enters how Claude should behave and respond, and confirms with "Save instructions." This saved guidance is known as project instructions, and Claude applies it in each of the project's chats.